An analyst at a coffee wholesaler perfected a price-sheet workflow in claude.ai and told the backend developer it was ready to use. The developer's server-side agent, which calls the Claude API, can't find it anywhere, and neither can a colleague working in Claude Code.

Nothing is broken. The workflow is a custom Agent Skill, a directory containing `SKILL.md` and any bundled files, and custom Skills do not sync across surfaces. The rule runs in both directions: a Skill uploaded to the API is not available on claude.ai or in Claude Code, and a Skill added on one of those surfaces is not available through the API.

Each surface requires separate uploads and management. The developer takes the price-sheet Skill's files and uploads them through the Skills API for the server-side agent, and the colleague sets the Skill up separately for Claude Code.